An MCP client polling an asynchronous task is allowed a point at which to give up on it. That point is the task's creation time, `createdAt`, plus its time to live. Once it has passed without the observable status reflecting the update, the client MAY regard the task as unusable. The time to live is the `ttlMs` field, and the backstop applies only when the field is non-null. A later response can carry a different value, since it MAY change while the task exists. SEP-2663, the Tasks Extension proposal of 2026-04-27, records this accepted design, and the current specification takes precedence.